**Inherited a project where the Claude API tool is literally `{"name": "weather", "description": "weather"}` plus a schema. If I only fix a couple of things, which?**

Fix the name and the description. A specific name is better than a vague one, so `weather` becomes `get_current_weather`. The description needs real detail, because Claude relies heavily on it to understand when and how to use the tool. State the condition that should trigger a call as well as what the tool does:

```json
{
  "name": "get_current_weather",
  "description": "Get current weather for a location. Call this when the user asks about conditions right now in a specific city.",
  "input_schema": {
    "type": "object",
    "properties": {
      "location": {
        "type": "string",
        "description": "City and state, e.g., San Francisco, CA"
      }
    },
    "required": ["location"]
  }
}
```